**Decision Guide: The Considerations Behind YMCA South Australia's Choice of Claude**

YMCA South Australia, a nonprofit social enterprise with around 1,250 staff and more than 65 locations, takes in over $50 million a year, predominantly through government contracts. Its programs cover recreation, aquatics, gymnastics, children's services and allied health. Its Claude case study shows how several considerations played out.

**Governance fit.** The organization holds sensitive data from children's services, health programs and employment records. Not all of that data touches AI tools, but it wanted a platform whose governance framework matched its own obligations. Devan Seamans, Head of Marketing and Technology, said: "Anthropic's approach to safety and the enterprise controls they've invested in gave us confidence to build on the platform."

**One tool across the organization.** Use began organically with a single team member. Moving to Claude for Nonprofits then consolidated staff on one tool, which lowered security, compliance and billing overhead and produced a cohort learning together.

**Where the effort goes.** IT Manager Regan Marshall called the technical implementation "straightforward" and said the bigger investment was change management, because AI requires a fundamentally different way of thinking about how to approach work and that shift takes time.

**Return on revenue-related and contracted work.** Tender submissions are the proposals written to win and retain government contracts. The organization reported 20–30% time savings on their content and measurable gains in submission quality. HTML/CSS development, email template coding and integration troubleshooting, once contracted out, are now done internally.